**Every user message in my chat product passes through an intent router first, and the wait is noticeable. Which Claude model belongs in that slot?**

Claude Haiku 5.5 fits that position. It is built for work that arrives in large volumes and can't tolerate much delay, and routing is one of its intended uses, along with classification, extraction, and subagent tasks. In comparative latency, which ranks models relative to the current Claude lineup, it is rated Fastest.

That rating is relative and doesn't promise a specific response time. What your users experience depends on how long the prompt is, how much text the model writes, and the thinking effort, the setting that steers how much the model thinks.